**Q: We made our #backend channel private, and a code channel started from it seems to have lost #backend's instructions. Expected?**

Yes. In Claude Tag (its API is a beta for Claude Enterprise organizations only), a code channel is a channel started from another channel, called its parent. The parent counts as an inheritance level between the code channel and the workspace only while it's a public channel in the same workspace. A private #backend no longer meets that condition.

Even as a public parent, it contributes just two settings: the instructions and the environment (`environment_id`). Values it stores for `model`, `enabled`, `guest_policy` or `reply_mode` don't pass to the code channel.